**If I mount something at `/reports/q3.json`, what full path does the agent actually open?**

It opens `/mnt/session/uploads/reports/q3.json`. In Claude Managed Agents (beta), the `mount_path` on a file resource is interpreted beneath the session's uploads directory, so you get the sandbox location by putting `/mnt/session/uploads` in front of whatever you passed. The same rule turns `/data.csv` into `/mnt/session/uploads/data.csv`. With the Python SDK:

```python
session = client.beta.sessions.create(
    agent=agent.id,
    environment_id=environment.id,
    resources=[
        {
            "type": "file",
            "file_id": file.id,
            "mount_path": "/reports/q3.json",
        },
    ],
)
```

Here `file` is the object returned by a Files API upload. On Amazon Bedrock, sessions receive files without the Files API, so the upload step differs there.